# Design note: embedding Claude Code in an application's trace

**Goal.** A job runner launches Claude Code as a subprocess and already has its own distributed trace. We want Claude Code's spans and events to show up inside it, using Claude Code's beta tracing.

**Launch mode.** The runner must use the Agent SDK or `claude -p`. In those two modes, Claude Code reads `TRACEPARENT` and `TRACESTATE`, the W3C trace context variables, from its environment each time it starts an interaction span. An interactive session would not work, because it ignores inbound `TRACEPARENT` to avoid adopting ambient values from CI or containers.

```bash
# RUNNER_TRACEPARENT holds the runner's active W3C trace context
TRACEPARENT="$RUNNER_TRACEPARENT" claude -p "Summarize the failing tests"
```

**Resulting tree.** `claude_code.interaction`, normally the root opened by a prompt that starts a turn, becomes a child of the runner's span. Beneath it are `claude_code.llm_request` for API calls, `claude_code.tool` for tool calls and, with detailed beta tracing only, `claude_code.hook` for hook executions.

**Events.** With `TRACEPARENT` set in these modes, every OTLP event log record includes `trace_id` and `span_id` values linking it to the runner's trace. This holds even without a traces exporter, so the logging backend can correlate events on its own.

**Deferred tools.** If a `PreToolUse` hook defers a call, Claude Code saves the deferring turn's trace context. On resume, the re-run tool's spans attach to that original turn's `claude_code.interaction` span, so dashboards should look for them in the earlier trace.